An IT technician at a property management office is asked to let the staff's AI agent read leases. Before agreeing, he wants to know two things: whether the tool runs on their own machines or elsewhere, and how people log in.

Revalidata Contracts, the contract deadline reader in the Claude plugin marketplace, answers both in one line of its listing: "Remote MCP server with OAuth sign-in." An MCP (Model Context Protocol) server supplies tools that an AI agent can call, and a remote one is reached over the network instead of being run locally. OAuth is the sign-in method that users go through to authorize the connection.

For the technician, this means the agent connects to a remote server, with access granted by OAuth sign-in. The listing at claude.com/marketplace/plugins/prism-mcp provides an "Add to Claude" button.